**Claude Tag generated a file during a long job, the Slack thread went quiet, and now the file's missing. I assumed everything was saved. What actually persists?**

Files that exist only in the sandbox, the computer where Claude runs commands, don't survive idle periods. Claude recreates them if you ask.

Three things do survive: the conversation and its context (for as long as the session is kept), channel memory, and any work that was pushed, posted, or opened as a pull request, which lives on in the external system.

For long tasks, tell Claude to push branches and post drafts as it goes. Your deliverables then land somewhere durable while the work is still running.